Which credential can a Claude Platform pipeline present when it calls `/v1/compliance/activities`? There are two candidates, so an integration is not tied to one kind of key: it may hold an Admin API key or a Compliance Access Key. What decides whether that key can read the Compliance API Activity Feed is a required scope on it, named `read:compliance_activities`.